A manufacturer is about to connect its own Amazon S3 bucket to a maintenance assistant built on Claude Platform. Its cloud engineer asks the vendor's developer which permissions the setup will create, and the developer starts typing a summary from memory.

He can point to the real text instead. For Enterprise Frontier Safeguards (EFS) with a customer-held bucket, the Amazon S3 setup comes as a seven-role CloudFormation template and as a Terraform file. Anthropic's documentation publishes copies of both, and those copies show each role's full policy, so the engineer can read exactly what every role is allowed to do.

The published copies are for review only. When it's time to build, the manufacturer runs the file from the Create in AWS step of the **Connect storage** dialog box in the Claude Console, and no other file.